# Worked example: one bonus, three verdicts in the Claude Cookbook rule engine

The rule engine from the Claude Cookbook content moderation guide (Python) runs without any model, so hand-written rules are enough to study it. These two synthetic rules share a violation and differ in action and scope:

```python
from engine import evaluate

demo_rules = [
    {
        "id": "bonus_cap_flag",
        "policy_text": "Sign-up bonuses over $1000 are flagged for review.",
        "action": "flag",
        "when": {"field": "bonus_amount_usd", "op": "gt", "value": 1000},
    },
    {
        "id": "nj_bonus_cap_block",
        "policy_text": "In New Jersey, sign-up bonuses over $1000 are blocked.",
        "action": "block",
        "scope": {"field": "state", "op": "eq", "value": "NJ"},
        "when": {"field": "bonus_amount_usd", "op": "gt", "value": 1000},
    },
]
fields = {"bonus_amount_usd": 1500}
print(evaluate(demo_rules, fields, {"state": "CA"}).explain())
print(evaluate(demo_rules, fields, {"state": "NJ"}).explain())
print(evaluate(demo_rules, {"bonus_amount_usd": None}, {"state": "NJ"}).explain())
```

With California as context the decision is FLAG. The first rule fires on 1500, and `nj_bonus_cap_block` is listed as out of scope.

With New Jersey the same fields give BLOCK. Both rules fire, and `evaluate` ranks outcomes in a fixed order: any fired `block` rule wins, then any fired rule gives `flag`, then any unknown rule gives `needs_review`, and only after that comes `approve`.

```
DECISION: BLOCK
  ✗ [flag] bonus_cap_flag
      T  bonus_amount_usd gt 1000  (actual: 1500)
  ✗ [block] nj_bonus_cap_block
      scope:
        T  state eq 'NJ'  (actual: 'NJ')
      T  bonus_amount_usd gt 1000  (actual: 1500)
```

This text comes from `.explain()`, which reports the decision, the assertions with their actual values, the out-of-scope rules and any fields that could not be determined. It draws on a trace in which the engine records every assertion together with its `all`/`any`/`not` structure.

The third call shows three-valued logic. A null amount is neither above nor below 1000, so it evaluates to unknown, spreading through conditions the way a null does in SQL. Both rules report "could not determine: bonus_amount_usd", and the decision is NEEDS_REVIEW.